# Worked example: turning an agent mock into a replayed answer

A team tests a Claude Code plugin with `claude plugin eval` (v2.1.269 or later). The plugin calls a `search_issues` tool on an MCP server named `tracker`, and the team wants plausible results for whatever query Claude sends. They save this mock as `evals/mocks/tracker/search_issues.md`:

```markdown
---
type: agent
---

Act as an issue tracker. Return up to three issues that match the query.
```

**First runs.** Because of `type: agent`, the judge model answers as the server, following the instructions in the body. The judge is the model selected by `--judge-model`. Two runs can get different search results, and choosing another judge changes them too. The team also watches call volume. Agent mock calls in one run share a budget of four times the case's `max_turns`, so a case with `max_turns` of 10 allows 40 calls, and call 41 would abort the run with score 0.

**Collecting recordings.** One run completes with neither an error nor an abort. Claude Code stores every answer the agent mock gave in `mock-recordings/`, inside the results directory. A run that errored or aborted would not meet the condition for saving.

**Adopting them.** The team opens `ADOPT.txt` in `mock-recordings/`. It lists each recording together with its destination, the `.replay/<server>/` directory beside the mock that produced it. They copy the recordings there.

**Later runs.** When Claude makes a call identical to a recorded one, the answer comes from the copied recording and no model call is made for it.

**Committing.** The team adds `mocks/.replay/` to version control along with the rest of `mocks/`, which makes CI runs repeatable.